Auditing an organization's use of Claude means seeing logins, conversations, uploads, project changes, administrative actions, and platform events in one place. Anthropic collects these into a single stream with the latest event at the top and older ones below it. Events are labeled with one of hundreds of type values, among them `claude_file_uploaded` and `claude_chat_created`. That stream is the Compliance API's Activity Feed, read with a `GET` request to `https://api.anthropic.com/v1/compliance/activities`.